User profile IDs accompany each request when you offer Enterprise Frontier Safeguards (EFS) to your Claude customers, a beta capability. The ID refers to a user profile, an API record through which Anthropic separates the requests of one customer or application from your own requests and from those of your other customers. The ID is needed because a single workspace with EFS on can carry requests from many customers.